`BigQuery:bigquery_schema` and `GitHub:create_issue` are examples of fully qualified MCP (Model Context Protocol) tool names as they appear in the instructions of an Agent Skill for Claude:

```markdown
Use the BigQuery:bigquery_schema tool to retrieve table schemas.
Use the GitHub:create_issue tool to create issues.
```

In these two lines, `BigQuery` and `GitHub` identify MCP servers. The names after the colons, `bigquery_schema` and `create_issue`, identify tools within those servers: the first retrieves table schemas and the second creates issues. Both follow the format `ServerName:tool_name`.